**Testing, type checking and formatting commands for the base action**

To format code with Prettier, a contributor runs `bun run format`, and to check the formatting, the command is `bun run format:check`. Type checking is done with `bun run typecheck`, while `bun test` runs the whole set of tests. Those four Bun commands are the development scripts available in Claude Code Base Action, the GitHub Action in the anthropics/claude-code-action repository that lets a GitHub Actions workflow run Claude Code.